An engineer building a supplier-ordering agent keeps two lists of permitted sites. One governs the pages Claude asks to open, and a copy governs the background requests that the browser sends. The lists have drifted apart.

With the browser toolset (beta, in the Anthropic Python and TypeScript SDKs), one function can serve both checks. The URL policy runs before `navigate`. A driver, the code that operates the browser, can also check requests if it has request interception. It does so in its request hook, the function that the automation library calls before each request. The hook should call the same function as the policy, such as `is_allowed` in Python or `isAllowed` in TypeScript, so the rules are written once:

```python
from anthropic.tools import ToolError
from anthropic.tools.browser import BetaURLContext


# is_allowed(url) is your own function that returns a bool
def url_policy(context: BetaURLContext, url: str) -> None:
    if not is_allowed(url):
        raise ToolError(f"blocked: {url} is not on an allowed host")


# In the driver class, registered on a Playwright browser context
def _guard(self, route):
    if not is_allowed(route.request.url):
        return route.abort("blockedbyclient")
    route.continue_()
```